**Q: I started a Research run in Claude Desktop and thought of a follow-up halfway through. Do I have to sit on it until the report finishes?**

You don't have to wait before sending it. Claude Desktop v1.32885.1, released 2026-08-18, added message queueing during Research. With that release, a message sent while a Research run was in progress went into a queue, and the app sent it when the report was ready. Keep the timing in mind: your follow-up is held until the report arrives and goes out after it, so type it whenever it occurs to you and let the queue deliver it.